**Q: Exact flag and env var names for project and workspace, please. `ant` CLI, Claude Models on Google Cloud (Anthropic managed).**

A: Each of the two IDs has a flag form and an environment variable form, and either one works:

- Project ID: `--google-cloud-project` or `ANTHROPIC_GOOGLE_CLOUD_PROJECT`
- Workspace ID: `--google-cloud-workspace-id` or `ANTHROPIC_GOOGLE_CLOUD_WORKSPACE_ID`

These settings go along with Google Application Default Credentials, which `ant` uses on this platform instead of `ant auth login` or an API key. After setting them, run `ant auth status` and look for `(active)` on the `Google Cloud` row. When you chose flags, add the same flags to the status command. An API key, authentication token, configuration profile, or Anthropic's federation variables can take precedence over these settings, so leave those unset.